**Q: Writing an internal glossary. Can I define "administrator" as "org member with the Admin role" and use that for everything Claude?**

That entry needs two corrections. For Claude Platform OAuth, a Beta Service, an administrator is a member of a Claude organization who holds either the Admin role or the Billing role, so "Admin" alone is too narrow. "Everything Claude" is too broad, because this meaning applies only to Claude Platform OAuth.

Label the related entries the same way. User profile (a record in your organization standing for a customer), connection (the record of a link to your app, with an `ocon_` ID), and identity provider (your own JWT-signing service, never Anthropic) are also defined only for Claude Platform OAuth.